Files that nobody on the team uploaded keep showing up each day under `inventory/`, and a developer on a karaoke song-request bot suspects a stray job. The bucket holds safety data from the bot's Claude workspace.

Amazon S3 itself is writing them. The setup file for Enterprise Frontier Safeguards (EFS, in beta) customer-owned storage configures S3 Inventory, and the bucket policy lets Amazon S3 deliver the reports into the same bucket.

Daily reports for the `slab/` and `media/` prefixes arrive under `inventory/`. Two more reports cover the same prefixes beneath `safeguards-data/`, and those are delivered under `safeguards-data/inventory/`. He can therefore expect report files in both places. A lifecycle rule expires inventory reports after 14 days.